How much room does Claude have for a multi-request analysis run in Anthropic's sandbox? Compute is 1 CPU, memory is 5 GiB RAM, and storage is 5 GiB disk. Later requests can reuse the same environment, which persists for 30 days. These figures describe a container of the code execution tool, the Claude API's server-side tool for running code.